**Adding an MCP server with `/mcp`**

`/mcp` opens the dialog for Model Context Protocol (MCP) servers in the Claude Code VS Code extension. MCP servers give Claude access to external tools, databases, and APIs. To add one:

1. Type `/mcp` in the prompt box.
2. Click **Add server** and enter a name.
3. Select the stdio transport and enter the command for a local command, or select the HTTP transport and enter the URL for a URL.
4. Select a scope and click **Add server** at the bottom of the form.
5. Start a new conversation, type `/mcp` again, and check for **Connected**.